**Q: My understanding is that when I change something with the Claude Admin API's connector endpoints, it leaves a record. Do I have that right, and where does the record go?**

You have it right. Every change made through the connector endpoints of Claude's Admin API is recorded on the compliance activity feed. The changes an admin can make with those endpoints include approving a connector request, denying one (with or without also blocking the connector), setting a block, and removing a block.

Anthropic described this behavior in the Claude changelog on December 9, 2026, when it announced the connector endpoints in beta for Enterprise plans. HIPAA organizations aren't included.